**Freezing a plugin on its current version**

To hold members of a Claude Enterprise organization on the plugin version they have while new builds keep being uploaded, pin the plugin. Decide carefully, as pinning cannot be reversed. Afterwards the plugin reports `served_version_pinned: true`. Repeating the step on an already pinned plugin with no version waiting looks inert: fields stay put, no event appears and no scan check runs. It nonetheless sets the pin through the Plugins API, invisibly. The step is passing the currently served version as `served_version_id` to `POST /v1/organizations/plugins/{plugin_id}`.